**Creating a custom Skill from the command line**

To upload your own Skill to the Claude API from a shell, send its files as multipart form-data with your API key in an `Authorization: Bearer` header and `anthropic-version: 2026-10-21`. The upload must include a SKILL.md file at the root of one top-level directory. The sample response shows a Skill object whose `source.type` is `"custom"`. This is the Create Skill call, `POST /v1/skills`:

```bash
curl https://api.anthropic.com/v1/skills \
    -H 'Content-Type: multipart/form-data' \
    -H 'anthropic-version: 2026-10-21' \
    -H "Authorization: Bearer $ANTHROPIC_API_KEY" \
    -F 'files[]=@/path/to/file'
```